# The one-way rule for web access in multiagent sessions

Claude Managed Agents (beta, header `managed-agents-2026-04-01`) lets an agent limit its `web_search` and `web_fetch` tools with a domain list. `allowed_domains` names the only hosts a tool can reach, and `blocked_domains` names hosts it can never reach. Each tool entry sets at most one of the two.

A multiagent session involves several agents. The session runs one agent, called the session's agent. Other agents appear in the `predefined_agents` list of `subagents`, and these are the listed agents. When a listed agent works in a thread, no list replaces another. Three sets of per-tool lists are enforced together:

1. The lists that the listed agent defines for itself.
2. The lists of any agent that called it.
3. The lists that the session's agent has now.

The two kinds of list combine differently. Allow lists intersect, so a host is reachable only when each `allowed_domains` list in force covers it. Block lists form a union, so a host named in any `blocked_domains` list is unreachable.

Suppose the session's agent allows `example.com` for `web_fetch`, which also covers its subdomains. A listed agent that blocks `forum.example.com` still works inside `example.com` and loses only the forum host and its subdomains. A different listed agent that allows `docs.example.com` and `example.org` gets only the overlap, `docs.example.com`. Its `example.org` entry has no effect, because the session's agent does not cover that host.

Both cases follow from one property: a listed agent can shrink the set of hosts that a web tool reaches, and it cannot enlarge that set. A host that a listed agent needs must also be permitted by the session's agent.